To turn a Markdown regulatory digest into a .docx file, the suggested command is `pandoc <path> -o <path>.docx`, where `<path>` is the location reported after the write. The file can also be shared unchanged. When no file could be saved, whether from a permission problem, a disk problem or a missing directory the user never authorized creating, the digest appears in chat only and the user is told of the failure. Both behaviors come from reg-feed-watcher, a skill in the regulatory-legal plugin of Anthropic's claude-for-legal GitHub repository.